**Where Claude Fable 5.2 is available**

Claude Fable 5.2 is available on five platforms: the Claude API, Claude Platform on AWS, Amazon Bedrock, Google Cloud, and Microsoft Foundry. Anthropic lists these in the claude.com changelog entry that announced the model. One platform difference is noted there: computer use with Fable 5.2 requires the `computer_toolset_20260801` toolset, but Amazon Bedrock doesn't need it.